**Access review questions for the 0.20.0 upgrade**

Ask two questions before upgrading self-hosted Claude Managed Agents to 0.20.0. Do you run your own authorization service? If so, its rules and your settings need updates, without which the server fails to start or the rules grant more than intended. Does any service trust session metadata found in headers or agent tokens? Then impersonation is possible, since 0.20.0 let one role set that metadata. Restrict that role, `developer`, to people you trust.